Two hundred developers at an online marketplace use Claude Code, and the infrastructure manager expects to move from one model provider to another next year. He dreads editing settings on two hundred machines.

An LLM gateway, a service that forwards Claude Code's requests to the provider, lets him change the provider in gateway configuration without touching developer machines. That holds on one condition: the gateway must expose a single Anthropic-format endpoint regardless of which upstream provider sits behind it. Developers keep pointing at that endpoint while the upstream changes.

A gateway that exposes a provider's own format doesn't give him this. It ties the client configuration to that provider, and it changes what Claude Code sends and which defaults it applies. When comparing products, he should check which format each one presents to Claude Code. Anthropic doesn't support routing Claude Code to non-Claude models through any gateway.